**Q: Need a working curl for updating a Claude Managed Agents agent. Which headers?**

This call to the beta Update Agent endpoint on the Claude API changes the description and system prompt:

```bash
curl https://api.anthropic.com/v1/agents/$AGENT_ID \
    -H 'Content-Type: application/json' \
    -H 'anthropic-version: 2026-10-21' \
    -H 'anthropic-beta: managed-agents-2026-04-01' \
    -H "Authorization: Bearer $ANTHROPIC_API_KEY" \
    -d '{
          "description": "updated",
          "system": "You are a general-purpose agent that can research, write code, run commands, and use connected tools to complete the user'\''s task end to end.",
          "version": 1
        }'
```

`$AGENT_ID` is the agent's unique identifier, and the API key goes in the `Authorization` header as a bearer token. The `version` value makes the request fail if it doesn't match the agent's current version on the server. The endpoint also accepts an optional `anthropic-workspace-id` header.